To label a position known only by an iCapital product id without guessing, there are two routes. A connected Addepar account can provide the fund name, strategy and vintage year, and those details are credited to Addepar. Without that connection, the identifier itself becomes the row label, the missing name is acknowledged, and the advisor is invited to supply it directly or through an uploaded statement. These are Claude's row-naming instructions in the alts-brief skill of Anthropic's Claude for Financial Advisors plugin.